**We deploy with GitHub Actions. How do I script it in Python so that main-branch deploys act as our Claude Platform service account?**

Create a Workload Identity Federation rule, which lets matching JWTs from an issuer mint tokens that act as a service account. The GitHub Actions issuer (`fdis_...`) and the service account (`svac_...`) supply the IDs. The Python SDK sends an `org:admin` OAuth token from `ANTHROPIC_AUTH_TOKEN`.

```python
client = anthropic.Anthropic()

rule = client.organization.federation.rules.create(
    name="gha-deploy",
    issuer_id="fdis_01ABCDEFabcdef0123456789XY",
    match={
        "subject_prefix": "repo:my-org/my-repo:ref:refs/heads/main",
        "claims": {"repository_owner": "my-org"},
    },
    target={
        "type": "service_account",
        "service_account_id": "svac_01ABCDEFabcdef0123456789XY",
    },
    workspace_id="wrkspc_01JwQvzr7rXLA5AGx3HKfFUJ",
    oauth_scope="workspace:developer",
    token_lifetime_seconds=600,
)
```

The `match` object names the main branch of `my-org/my-repo` in `subject_prefix` and the repository owner in `claims`. The `target` picks the service account, `workspace_id` enables the rule in that workspace, and the token lifetime is 600 seconds.